# Code review: adding a team skill to a TypeScript Agent SDK service

**The change.** The author wants Claude to use a skill shared by the team in a Claude Agent SDK session, and asks in the description which SDK call registers it. The options so far:

```typescript
const options = { settingSources: ["user"], skills: "all" };
```

**Comment 1: no call registers a skill.** Subagents can be defined in code through the `agents` option, but skills have no programmatic registration API. A skill has to exist as a file. Create a directory for it and put a `SKILL.md` inside, following the pattern `.claude/skills/<name>/SKILL.md`.

**Comment 2: `settingSources` drops the project.** Once this option is set explicitly, it must list each source you want. `'user'` retains personal skills. Project skills, along with skills from added directories, require `'project'`. If the skill has to come from some specific path instead, the `plugins` option can load it from there.

**Suggested version.** This loads both sources, enables every discovered skill and pre-approves the tools that skills commonly need:

```typescript
import { query } from "@anthropic-ai/claude-agent-sdk";

for await (const message of query({
  prompt: "Help me process this PDF document",
  options: {
    cwd: process.cwd(),
    settingSources: ["user", "project"],
    skills: "all",
    allowedTools: ["Read", "Write", "Bash"]
  }
})) {
  console.log(message);
}
```

**Comment 3: note the launch directory.** Because `cwd` is `process.cwd()`, the service has to start inside a project where `.claude/skills/` exists in the current directory or in a parent, up to the repository root. Please confirm that the start script runs from such a location before merging.